When a restaurant chain that licenses a menu-planning tool brings in its sister catering company, a developer considers pointing the newcomer at the chain's existing customer record, which is already flagged as qualifying.

On Claude Platform, offering zero data retention (ZDR) to an end customer requires marking them as eligible on their user profile. A mark covers only the end customer that was checked, so the chain's user profile must not be reused for the caterer or anyone else. The caterer needs its own eligibility check and, if it passes, its own marked profile.

The mark is a statement to Anthropic. By setting it, the vendor says that it established the customer's eligibility as its terms require. If those terms require records, the mark also says that the vendor holds them, and Anthropic might audit them.